**Questions and Answers: Team, Goal and Pattern Data in the Find Your Great Connector**

The Find Your Great connector lets Claude read categories of a user's work record, known as scopes. These answers concern four of those scopes and the limits on access.

*What does the Team scope include?*
It covers members, teams and how work connects to business outcomes.

*Can the connector read a colleague's data?*
According to the connector's listing on the Claude marketplace, it cannot. Each tool is scoped to the account that authorized the connection, and the listing says it can therefore never read another member's data.

*Which tool names mention members or teams?*
The tool set includes `get_member_detail`, `get_member_scores`, `get_member_impact_chain`, `get_team_detail` and `get_team_goal_detail`. Other tools include `get_evaluation_detail`, `get_score_history`, `get_plan_detail`, `get_great_detail`, `get_value_barrier_detail` and `get_company_research`.

*Where are team goals and development plans found?*
Both fall under Plans & Goals, which also holds personal narratives.

*What is in Patterns?*
That scope contains recurring strengths, growth areas and reputational traits, along with the dated moments that evidence them.

*Can Claude read updates written for stakeholders?*
The Impact Updates scope covers stakeholder updates about the user's work as well as their status.

*How does a user end Claude's access?*
Access can be revoked from Settings → Connections, and this can be done at any time.